**Q: How deep does the revenue page go in an earnings update built with the earnings-analysis skill?**

Revenue Analysis gets one page in the skill's report template, part of Anthropic's anthropics/financial-services repository. It explains the total revenue beat or miss, breaks revenue down by segment, geography or product, and covers year-over-year (YoY) and sequential trends. A comparison with guidance is included if guidance was provided. The page's table, Quarterly Revenue Progression, runs four quarters from Q[X-3] to the reported quarter Q[X], with total revenue and each segment on its own row and YoY and quarter-over-quarter (QoQ) change at the right:

```
                        Q[X-3]  Q[X-2]  Q[X-1]  Q[X]    YoY Chg  QoQ Chg
Total Revenue ($M)      X,XXX   X,XXX   X,XXX   X,XXX   +X%      +X%
  [Segment A] ($M)      XXX     XXX     XXX     XXX     +X%      +X%
```